Sofia wrote one helper function that picks the on-screen label for everything her Model Context Protocol (MCP) client lists: show the friendly label if there is one, otherwise show the identifier. It looks right for templates, but some tools appear under raw identifiers even though their servers supplied readable wording elsewhere.

Her helper misses an exception in MCP specification 2026-07-28. The general rule says that `title` is the human-readable label for user interfaces and that `name` should be displayed when `title` is not provided. That holds for a `Prompt` and a `PromptArgument`. For a `Tool`, however, `annotations.title` should be given precedence over `name` if it is present.

Sofia therefore adds a branch for tools. When a `Tool` has no `title`, her client checks `annotations.title` first and falls back to `name` only when that is missing as well.